# How Claude API errors reach a Swift app

Claude for Foundation Models, a beta Swift package for the OS 27 betas, makes Claude usable through Apple's `LanguageModelSession`. Its errors fall into three groups.

The first group consists of API errors mapped onto Apple's `LanguageModelError` cases:

| Condition | Case |
| --- | --- |
| Rate limit (HTTP 429) or overloaded (HTTP 529) | `.rateLimited` |
| Request past the configured timeout | `.timeout` |
| Request over the API's size limit (HTTP 413), or an invalid request whose message contains the word `context` | `.contextSizeExceeded` |

The second group is the package's own `ClaudeError`. Authentication failures appear as `.missingCredential`, or as `.attestationFailed` when the app authenticates with App Attest, Apple's app integrity service.

The third group covers the remaining API errors, including invalid requests and permission errors. Their type isn't public, so they can't be matched by name. A general `catch` receives them, and `localizedDescription` holds the API's message. The usual error for an overly long prompt belongs to this group, not to `.contextSizeExceeded`.

```swift
do {
  let response = try await session.respond(to: prompt)
  print(response.content)
} catch ClaudeError.missingCredential {
  // Prompt for a Developer API key.
} catch let error as LanguageModelError {
  // Rate limits, timeouts, guardrails, .contextSizeExceeded, decoding.
} catch {
  // Other ClaudeError cases, other API errors, transport errors.
  print(error.localizedDescription)
}
```

Apps commonly respond to `.rateLimited` in one of three ways. They answer that turn with `SystemLanguageModel`, Apple's on-device model, they queue the request, or they offer the user a retry control.